Because the Foundry User role from the cloud providers guide can also read a resource's API keys, the Claude Security plugin's CI.md warns against giving it to the scan job on Microsoft Foundry. A custom role takes its place. It has empty `Actions`, one `DataActions` entry, `Microsoft.CognitiveServices/accounts/AIServices/providers/action`, and the resource group as its assignable scope. It is defined with `az role definition create`, assigned to the job's Microsoft Entra application on the Foundry resource only, and named "Claude Security plugin scan".